A developer regularly asks Claude Desktop to pull code from an aging internal Git server and fetch data from an old web service. She wants to know whether those requests will keep working next year.

It depends on the encryption those servers support. In chats and tasks, Claude runs commands such as `curl`, `git` and `ssh`. Under the security change announced by the notice "Claude may stop connecting to some older servers", these commands, when Claude runs them there, will stop connecting to HTTPS and SSH servers that support only older encryption methods. Examples are finite field Diffie-Hellman key exchange and DSA keys. The steps apply to Claude for Government and Claude Desktop on third-party (3P), and servers should be ready by January 4, 2027. Hosts for SSH remote sessions fall under a separate notice with different requirements and dates.